**Routing each desktop action to the right Python function**

When Claude asks for a desktop action, the `name` field of its `tool_use` block says which one, and `input` carries the arguments. Your code matches that name to a function and raises an exception when nothing matches. In the Python sketch below, `capture_screenshot`, `click` and `type_text` are functions you write to act on your display.

```python
def handle_computer_action(name, tool_input):
    match name:
        case "screenshot":
            return capture_screenshot()
        case "left_click":
            return click(tool_input.get("coordinate"))
        case "type":
            return type_text(tool_input["text"])
    raise ValueError(f"Unknown or unimplemented member: {name}")
```

This dispatcher is the action handler for the Claude API's computer use tool, `computer_toolset_20260801`.